**Which settings can I put on the compaction edit in the Claude Messages API?**

*I've turned on automatic summarization for long chats. Is there anything to tune, or is it just on/off?*

Threshold compaction, the beta feature that summarizes older context once a conversation reaches a token threshold, is configured by an entry in `context_management.edits` and needs the `compact-2026-01-12` beta header. The entry takes four parameters:

| Parameter | Type | Default |
| --- | --- | --- |
| `type` | string | Required, must be `"compact_20260112"` |
| `trigger` | object | `{"type": "input_tokens", "value": 150000}` |
| `pause_after_compaction` | boolean | `false` |
| `instructions` | string | `null` |

Use `trigger` to choose when compaction starts, `pause_after_compaction` to stop once the summary is generated, and `instructions` to supply your own summarization prompt in place of the default. Only `type` is required.